**Q: So in run1-toml the scratch port had the nicer TypeScript API and still lost on that point? Am I reading it correctly?**

You are. The run1-toml difference report in Anthropic's code-migration-kit-with-claude-code conceded that Translation B, the scratch baseline port of toml 0.10.2, had a surface that was better greenfield TypeScript design. It still ruled the API-surface difference "rulebook right" in favor of Translation A, the rulebook port, and limited the ruling to that migration's purpose.

Its reason was that grep-parity and scenario reuse depend on the surface. B's redesign was the kind of improvement that rulebook rule S0, under which one class maps to one class, explicitly forbids. Rule S4 adds that names must be exact and bans renames beyond case convention.